**Q: I've maintained suppression lists for other scanners for years. What does Anthropic say makes good custom filtering instructions for the Claude Code Security Reviewer Action?**

Two of the documented best practices concern what the text should say. The first is to be specific by including details about your security architecture. The example given is "We use AWS Cognito for all authentication". The second is to document assumptions by explaining why certain patterns are excluded, and the example there is "k8s resource limits prevent DOS". So an exclusion should come with its reason, and the file should describe how your systems are actually secured. These instructions go in the plain-text file that the action's `false-positive-filtering-instructions` input points to, where they help filter out findings that are not real vulnerabilities.